**Which services Claude for Healthcare can procedure-code**

CPT Category II tracking codes are covered only in a quality-reporting context by the procedure coding skill of Claude for Healthcare, Anthropic's experimental plugin. The rest of the stated coverage runs across imaging, lab/path, medicine services, procedures/surgery and E/M (evaluation and management), along with HCPCS Level II supplies, devices, observation and screening services. The skill with this scope is `procedure-coding`, found in the anthropics/healthcare GitHub repository.